Each region of a gym chain runs its own workout-plan writer against the Claude API, and each is a separate service app in Okta. The platform engineer would like Anthropic to recognize them by an attribute such as their team, since the generated app identifiers mean little to anyone reading the configuration.

Workload Identity Federation supports this through custom claims, which are extra fields in the Okta access token. They are optional; the basic setup matches on `sub`, the app's Client ID. To match on something else, the engineer opens the Okta custom authorization server's **Claims** tab and adds a claim to the access token.

On the Anthropic side, the federation rule can then match on that claim instead of the Client ID. Two mechanisms exist: the `claims` map, or a `condition` written in Common Expression Language (CEL).